A fitness studio's Android app is supposed to bring members into a live class. Tomás, its only developer, watches the video component start up without complaint, and then every attempt to enter the class is rejected at once.

The Zoom plugin for Claude, a partner-built plugin in anthropics/knowledge-work-plugins, treats this case in its Android troubleshooting guide for the Zoom Meeting SDK under "Init succeeds, join fails immediately." The guide gives three checks:

- Verify that the signature is fresh and that the role is correct.
- Confirm that the meeting number and passcode are exact values.
- Confirm that the auth path lines up with the join or start path, meaning attendee versus host.

For Tomás, the third check means asking whether the person entering is an attendee joining the class or the host starting it, and whether the authentication used matches that path.